**A Claude connector from the owners of SNOMED CT**

Ownership of the SNOMED CT clinical terminology rests with SNOMED International, and the same organization both built and maintains a connector that lets Claude search, validate and expand the terminology's concepts. Its Claude marketplace listing states: "Built and maintained by SNOMED International, the owners of SNOMED CT." The connector in question is called SNOMED CT Terminology.